Each ticket in Liam's help-desk app stores the ID of the agent conversation attached to it. To show a title on the ticket page, his backend lists every past conversation in the project and searches the array for a match.

A direct lookup exists in the TypeScript Agent SDK. `getSessionInfo()` reads metadata for one session by its UUID without scanning the full project directory.

```typescript
function getSessionInfo(
  sessionId: string,
  options?: GetSessionInfoOptions
): Promise<SDKSessionInfo | undefined>;
```

`sessionId` is required. `options.dir` sets the project directory path, and all project directories are searched when it is omitted. The result is an `SDKSessionInfo` metadata object, or `undefined` if the session is not found, so Liam handles that case:

```typescript
import { getSessionInfo } from "@anthropic-ai/claude-agent-sdk";

async function ticketTitle(sessionId: string) {
  const info = await getSessionInfo(sessionId, { dir: "/path/to/project" });
  return info ? info.summary : "Session not found";
}
```